**Is there a cheat sheet of what each browser driver member should hand back?**

Here is the list for a `BetaAbstractBrowserToolset20260801` subclass, the driver class of the beta browser toolset in the Python and TypeScript SDKs:

| Return value | Members |
| --- | --- |
| `BetaScreenshotResult` | `screenshot`, `zoom` |
| `BetaBrowserNavigateResult` | `navigate` |
| One tab entry | `new_tab`, `switch_tab` |
| A list of tab entries | `list_tabs` |
| Nothing | `close_tab` |
| A string | `read_page`, `get_page_text`, `find`, `read_console`, `read_network`, `javascript_exec` |

Any member outside this table, such as `left_click`, returns either nothing or a single line of text. The SDK builds the `tool_result` that Claude reads from whichever value the member returns.